A quality engineer reads a print whose position callout refers to three reference surfaces, A, B and C, but the drawing labels only A. She wants to know how the estimate deals with the two unlabeled ones without passing guesses off as fact.

The worked example (sample data) in the geometry estimate contract of Anthropic's claude-for-manufacturing plugin covers this case. A datum the drawing identifies is marked `basis: stated`. Datums referenced in a feature control frame without their features being identified are assigned from the dimension scheme and marked `basis: inferred`:

```yaml
datums:
  - { label: A, feature: "bottom face", basis: stated, source_ref: "drawing p1, view A, zone C3" }
  - { label: B, feature: "long side face", basis: inferred, source_ref: "drawing p1, KC-2 frame; feature not identified" }
```

Datum C, the short end face, is inferred too. Both B and C are raised in `questions_for_estimator` for confirmation at Gate 3, the estimator's review.